`unsupported_charset` is one of the two error codes specific to Validate Plugin Marketplace Archive, and it arrives with HTTP status 400. The code appears as the value of `error.details.error_code` in the response body. The endpoint, `POST /v1/organizations/plugin_marketplaces/validate_archive`, checks whether a `.zip` of a plugin marketplace directory would synchronize into claude.ai without connecting or storing it. It is a Plugins API method for Claude Enterprise organizations, and it is unavailable to Claude Platform (Claude Console) organizations and to organizations with HIPAA readiness enabled.